**Q: Inference hooks are still a preview thing for the Claude chat app only, right? Our engineers mostly live in Claude Code.**

Neither part is right. Inference hooks are generally available to Enterprise plans, and their coverage isn't limited to the chat app. They apply to Claude, Claude Code, Cowork, and all other Claude Enterprise products, so the prompts your engineers send in Claude Code are covered.

For anyone new to the term: with inference hooks on, Claude passes each prompt to a server your organization hosts and waits for an allow or deny answer before generating a response. The feature is turned on and managed by your Enterprise organization's Owners and Primary Owners.